Beatriz, a backend engineer at a travel startup, wants to rework how her service retries failed hotel lookups. She isn't sure of the right approach yet, and she doesn't want a pile of changed files to review before she has even agreed on a direction.

The planning step of the Claude Code workflow fits this moment. After Claude has read the relevant files, Beatriz asks it to think through the problem and create a plan instead of jumping straight to implementation. She tells it specifically not to write any code yet:

```
> Think through how to rework the retry logic for hotel lookups and create a plan. Don't write any code yet.
```

That instruction keeps Claude focused on the approach and the steps needed. When the plan looks solid, she asks Claude to implement it.